**Upload requirements: scope and failure response**

The upload requirements of the Claude Enterprise Plugins API apply equally to creating a plugin (`POST /v1/organizations/plugins`) and creating a version (`POST /v1/organizations/plugins/{plugin_id}/versions`). A refusal for breaking one is normally a `400` without an `error_code`, and no plugin or version is stored. The `message` explains what is wrong but might leave some problems out. Body size is the exception: more than 200 MB returns `413` with the error type `request_too_large`. Meeting every listed requirement is not a guarantee of acceptance, because the server makes further checks.